**Why two different summaries can both be right**

Two summaries of the same legal agreement may differ in wording and emphasis and still be equally valid, since many ways of condensing a document exist. Which features matter more or less is decided by what the summary will be used for. For these reasons the Claude Cookbook's summarization guide warns readers that evaluating the quality of a summary is difficult.